# Design note: how MCP messages say who sent them and where they belong

The Model Context Protocol (MCP), version 2026-07-28, exchanges JSON-RPC 2.0 messages between a client and a server. Much of the identifying information travels in `_meta`, a metadata object inside a message's `params`. This note covers three questions that an implementer has to answer for a message.

## Which client sent this request?

A server does not need connection state to identify a client, because each request describes its sender. `io.modelcontextprotocol/protocolVersion` and `io.modelcontextprotocol/clientCapabilities` appear in the `_meta` of every client request. `io.modelcontextprotocol/clientInfo`, for example `{"name": "example-client", "version": "1.0.0"}`, is normally present as well.

## Does this message need a response?

A request such as `subscriptions/listen` or `tools/list` has an `id`, which correlates it with its response. A notification has none:

```json
{
  "jsonrpc": "2.0",
  "method": "notifications/tools/list_changed",
  "params": {
    "_meta": {
      "io.modelcontextprotocol/subscriptionId": 4
    }
  }
}
```

The missing `id` follows JSON-RPC 2.0 notification semantics. The server expects no response, and the client sends none.

## Which subscription produced this notification?

A subscription is the long-lived stream that a client opens with `subscriptions/listen`. Each notification on it is tagged with `io.modelcontextprotocol/subscriptionId` in `_meta`, and the value is the JSON-RPC ID of the request that opened the stream. The message above belongs to the listen request that had `"id": 4`. The client therefore knows the value from the moment it sends the request and can correlate later notifications with their subscription.

Ordering is defined at the start of the stream. The first message to carry a subscription's ID is `notifications/subscriptions/acknowledged`, and the server sends no other notification for that subscription until the acknowledgment has gone out.